# Decision Guide: Which Zoom Raw-Data Send Interface Fits the Job?

The send-raw-data example in the Windows Meeting SDK skill of the Zoom plugin (`partner-built/zoom-plugin` in anthropics/knowledge-work-plugins) covers sending custom video and audio into a Zoom meeting. It lists streaming pre-recorded video files, AI-generated video or audio, custom video effects, screen capture injection and audio playback into meetings as things this enables. The choice of interface depends on which kind of media the application sends.

**If the content should go out as camera video,** implement IZoomSDKVideoSource, the virtual camera. A pre-recorded video file played as the "camera" is the case the example's code demonstrates.

**If the content is sound,** implement IZoomSDKVirtualAudioMicEvent, the virtual microphone. Audio playback into a meeting belongs here.

**If the content should go out as a screen share,** implement IZoomSDKShareSource, the virtual share source.

Choosing the virtual camera brings two further points to plan for.

The first is the pixel format. Frames are YUV420 (I420), laid out as one full-size Y plane for luminance and then U (Cb) and V (Cr) planes at half width and half height. A buffer therefore needs width × height × 1.5 bytes. At 1920x1080 that is 2,073,600 bytes of Y plus two 960x540 planes of 518,400 bytes each, or 3,110,400 bytes per frame.

The second is the SDK's advice on size and rate. IZoomSDKVideoSource has an onPropertyChange callback through which the SDK suggests a resolution and frame rate based on the network. The values arrive in a VideoSourceCapability argument named `suggest_cap` and are read as `suggest_cap.width`, `suggest_cap.height` and `suggest_cap.frame`.